Once your code has run an allowed custom tool for a Claude Managed Agents (beta) agent, the output has to go back to the session, linked to the `agent.custom_tool_use` event that requested it. The send isn't certain to succeed: an answer arriving late may be refused, and the Python SDK exception to catch for that is `anthropic.BadRequestError`. The event type that carries the output is `user.custom_tool_result`. In this example `call_tool` is your own function and `event` is the tool call.

```python
answer = {
    "type": "user.custom_tool_result",
    "custom_tool_use_id": event.id,
    "content": [{"type": "text", "text": call_tool(event.name, event.input)}],
}
try:
    client.beta.sessions.events.send(session_id, events=[answer])
except anthropic.BadRequestError as error:
    print(error.message)  # a late result can be refused
```